**Artifacts** is an organization setting that Claude Science depends on for Team and Enterprise plans. Three Claude Science features need it turned on: the interactive viewers, comments on results, and the LaTeX editor. The setting is found under **Organization settings > Artifacts** (claude.ai/admin-settings/artifacts), and a member who doesn't see these features should ask an Owner to check it.